Delegation, description, discernment, and diligence together make up the 4D framework, and Claude Academy offers a course that applies all four to student life. A student looking for that treatment, as opposed to the one aimed at faculty, instructional designers, and education leaders, should choose AI Fluency for students in the Claude for higher education collection.